A developer at a property management startup runs a Java endpoint that receives event notifications from Claude Platform. His handler pulls `data.id` out of every incoming event and then works out from context which kind of record that value refers to.

Version 3.22.0 of the Anthropic Java SDK, released 2026-12-14, added named resource IDs to webhook event data, such as `session_id`. The field name itself says which resource the value identifies. The same release deprecated `data.id`, the field that his handler depends on.

To update, he moves to SDK 3.22.0 or later and changes the webhook handler to read the named ID from the event data, using `session_id` where the value is a session's identifier. New handler code should use the named fields in place of the deprecated `data.id`.